The Trussi AI listing in the Claude marketplace, which presents a plugin connecting the Trussi roofing CRM to Claude, ends with a warning: "Only use plugins from developers you trust." The reason it gives is that Anthropic does not control which tools developers make available. Anthropic also cannot verify that those tools will work as intended or that they won't change.